Deleting a Claude Enterprise plugin marketplace in claude.ai removes its plugins too, yet the Compliance API Activity Feed shows no event for each plugin; the record is `marketplace_deleted`. When an administrator or owner starts a synchronization in claude.ai, or the default installation setting is changed, the feed shows `marketplace_updated`. The creation of the library marketplace by the organization's first upload appears as `marketplace_created`.